**Comparison: scVI and from-scratch scANVI, call by call**

The scRNA-seq integration reference in the scvi-tools skill of Anthropic's bio-research plugin uses closely parallel calls for scVI, its unsupervised batch-integration model, and for scANVI, the label-aware extension, when scANVI is trained from scratch. From-scratch training is the alternative route; the reference recommends initializing scANVI from a trained scVI model instead.

| Stage | scVI | scANVI from scratch |
|---|---|---|
| Register data | `scvi.model.SCVI.setup_anndata(adata, layer="counts", batch_key="batch")` | `scvi.model.SCANVI.setup_anndata(adata, layer="counts", batch_key="batch", labels_key="cell_type")` |
| Create model | `scvi.model.SCVI(adata, n_latent=30, n_layers=2, gene_likelihood="nb")` | `scvi.model.SCANVI(adata, n_latent=30, n_layers=2)` |
| Latent representation stored as | `adata.obsm["X_scVI"]` | `adata.obsm["X_scANVI"]` |

Registration differs by one argument, `labels_key`, which points scANVI to the cell type column. Both constructors ask for 30 latent dimensions through `n_latent` and an encoder/decoder depth of 2 through `n_layers`. The scVI call also sets `gene_likelihood`, where "nb" stands for negative binomial and "zinb" is the listed alternative. The from-scratch scANVI model is trained with `train(max_epochs=200)`.

After training, each model returns its embedding from `get_latent_representation()`. For scVI, the reference passes that embedding on to clustering and visualization, coloring the UMAP by batch and by Leiden cluster:

```python
adata.obsm["X_scVI"] = model.get_latent_representation()
sc.pp.neighbors(adata, use_rep="X_scVI", n_neighbors=15)
sc.tl.umap(adata)
sc.tl.leiden(adata, resolution=1.0)
sc.pl.umap(adata, color=["batch", "leiden"], ncols=2)
```

The scANVI workflow adds two outputs. Calling `predict()` gives predicted cell type labels for unlabeled cells, and calling `predict(soft=True)` gives prediction probabilities.